**Which hash function do `email_hash` and `name_hash` require?**

*Required algorithm for `email_hash` on a Claude API user profile? And does Anthropic hash it for me?*

No algorithm is required, and your platform computes the hash itself. On the beta Create User Profile endpoint (`POST /v1/user_profiles`), the `external_user_details` object has two such fields: `email_hash`, a hash of the entity's email address, and `name_hash`, a hash of the entity's name. Anthropic treats each value as an opaque string and does not prescribe the hash function. The length limit is 1 to 255 characters for each field. Both are optional. Under the legacy `user-profiles-2026-03-24` and `user-profiles-2026-08-18` beta headers, `external_user_details` is not accepted, so these fields cannot be sent there.